**404 `not_found_error` on Claude Mythos models**

A 404 `not_found_error` is what the Claude API returns for Claude Mythos 5.2, 5.1 and 5 when the data retention configuration doesn't meet their requirement of 30-day retention (absent qualification for zero data retention). Other Covered Models, the group subject to that requirement, return a 400 `invalid_request_error`. The 404 is ambiguous because it can also mean you lack access to the model. Ask your Anthropic account team to confirm access before you turn on retention.